Yuki's verifier compared the destination field of Claude's token to a string she had copied from a debug print, and the comparison failed once she switched libraries.

In the identity token that Claude Tag sends through Federated agent access, the `aud` (audience) claim is a JSON array with exactly one element:

```json
"aud": ["https://gateway.example.com"]
```

Some libraries print a one-element array as a bare string, which makes raw text comparison unreliable. Yuki should pass the expected value to her JWT library's audience option and let it do the matching.

A correct audience still doesn't tell her who sent the token. It identifies the destination, not the organization; for example, every organization's AWS tokens share `sts.amazonaws.com`. Her verifier must always check the subject, the `sub` claim, as well.